**Withdrawing a share before the invitee joins**

If a project or skill was shared with a non-member's email address and the share is taken back before that person joins the organization, Anthropic's Compliance API logs the withdrawal. The record says who had been invited (`invitee_email`) and what had been shared (`resource_id` and `resource_type`). It doesn't say which role had been offered, because only the `pending_share_created` activity of the pair carries `role`. `GET /v1/compliance/activities` returns the withdrawal with the type `pending_share_revoked`.